**Q: I teach first grade and haven't screened my students. What would Anthropic's lesson differentiation skill build in for the ones who are behind in reading?**

For grades K–2 with no formative data, the English language arts reference of the `k12-lesson-differentiation` skill says that phonics or decoding gaps are possible in below-level students. It gives Claude three instructions. First, apply comprehension scaffolds as concurrent supports. Second, include read-aloud permission as a teacher-side option, meaning a support the teacher provides rather than one printed on every task. Third, check whether a foundational literacy flag, covered by rule R3.5 of that reference, is warranted. The wording is "possible," so a decoding gap is something to check for and is not assumed.